**Q: Surely cache keep-alive costs balloon once every turn has a gap, since more gaps mean more pings?**

They grew, but only a little, when the gaps were short. In Anthropic's 20-issue triage tests, keep-alive requests (the unchanged prefix resent with `max_tokens: 0`) kept the 5-minute prompt cache warm. A Claude Fable 5.1 session averaged $2.29 USD with no pauses, $2.36 USD with 10% of turns paused, and $2.62 USD with every turn paused 6 minutes. Claude Fable 5.2 went from $2.23 to $2.29 to $2.50 USD across those schedules. Long gaps are a different case: with 45-minute pauses on a 5-issue subset, keep-alive cost more than the 1-hour cache on both models.